**Q: We've been on the same Claude model for ages, and a couple of newer generations have shipped in that tier. To save money on the Claude API, do I go down a tier from here?**

Look up before you look down. When a workload runs a model one or two generations behind the current one in its tier, the cheapest lever can be changing the model string to the newer model. In Anthropic's published runs, the cheapest upgrade was often the new model at a lower effort setting, where effort is the control that trades cost for intelligence. Test that combination before you consider a smaller tier. The saving is not guaranteed, so measure cost per completed task on your own workload.